Repeated or duplicated account research is avoided at Anthropic's business development team by a small memory file and a ledger. A second mechanism, feedback from individual reps on what Claude produced, is returned to the workflow, and John Albert claimed on August 7, 2026 that the workflow grows more useful with time as a result. Both belong to the team's prospecting skill, a scheduled task that runs overnight in Claude.